Claude Code, Anthropic's AI coding assistant, was in regular use among engineers at the financial operations company Ramp. Anthropic's customer story on Ramp reported that many of them used it daily and that nearly 50% used it weekly. The story's headline result stated this as "50% weekly active usage across engineering," and it presented the numbers as evidence of a high retention rate.